On Monday, Ingrid told the pull request agent to stop while she reworked a database query. By Wednesday she has pushed her changes and left a few comments, a check is failing, and nothing has come to fix it.

PR Steward, the agent that attempts to fix failing checks on GitHub pull requests, is behaving as designed. After a stop command such as `@claude stop`, it removes its labels and confirms in a comment. It then stays stopped when you push or comment later, so Ingrid's new commits didn't wake it.

She can restart it in either of two ways, and each needs write access to the repository. One is to add the `claude-pr-steward-watching` label again. The other is to start a top-level comment on the open pull request with this command:

```text
@claude steward
```